**The feedback loop and context management**

"Master the feedback loop" and "Practice context management" are two Claude Code communication skills in Anthropic's agentic coding guide. The first means giving specific feedback on output: "The error handling is too generic—add specific validation for email format and password length" guides better improvements than "fix the validation." The second means understanding what Claude Code retains within a session and what must be re-stated, and referring to previous work explicitly, as in "Using the authentication middleware from earlier, now add role-based permissions."